A Claude Enterprise user who works on Windows and wants Claude Code on their machine installs it from PowerShell. The installer depends on the operating system: macOS, Linux and WSL use the `install.sh` script, while Windows in PowerShell uses `install.ps1`. The PowerShell line to run is:

```powershell
irm https://claude.ai/install.ps1 | iex
```

Installation comes before starting the tool and signing in with the organization's single sign-on, so this line is where a Windows user begins.